**Four Java builders whose block-list methods were renamed in SDK v3 (Claude API)**

Check the builders of `MessageCreateParams`, `StructuredMessageCreateParams`, `MessageCountTokensParams`, and `BatchCreateParams.Request.Params` when moving Java code from v2 to v3. On each, the methods that accept a list of content blocks have new names. For a user turn, `addUserMessageOfBlockParams` and `addUserMessageOfBetaContentBlockParams` both become `addUserMessageOfContentBlockParams`. For an assistant turn, `addAssistantMessageOfBlockParams` and `addAssistantMessageOfBetaContentBlockParams` become `addAssistantMessageOfContentBlockParams`. For a system message, `addSystemMessageOfBlockParams` and `addSystemMessageOfBetaContentBlockParams` become `addSystemMessageOfBlocks`.